`Model: "claude-opus-5-6"` is how a request in the Claude API Go SDK names Claude Opus 5.6. The value on the right is an ordinary Go string literal, with no wrapper or conversion around it. The line compiles because the type `anthropic.Model` is an alias for `string`, so the compiler treats the two as the same type.

```go
params := anthropic.MessageNewParams{
    Model:     "claude-opus-5-6",
    MaxTokens: 16000,
    Messages: []anthropic.MessageParam{
        anthropic.NewUserMessage(anthropic.NewTextBlock("Name three rivers in Spain.")),
    },
}
```